Pushing a branch and opening a pull request are authenticated along separate paths in Claude Managed Agents (beta). The push travels through the Anthropic-side git proxy using the repo clone token, while the MCP call `create_pull_request` relies on a GitHub MCP OAuth credential kept in a vault. A session that does both therefore supplies the clone token as the `github_repository` resource's `authorization_token` and attaches the vault through `vault_ids`, as in this Python example:

```python
import os

session = client.beta.sessions.create(
    agent=agent.id,
    environment_id=env_id,
    vault_ids=[vault_id],  # authenticates MCP tools
    resources=[{
        "type": "github_repository",
        "url": "https://github.com/owner/repo",
        "authorization_token": os.environ["GITHUB_TOKEN"],  # authenticates git push
    }],
)
```